**Q: I have `validate_json`, `validate_python` and `validate_regex` for checking Claude's output. What's the glue that routes each test case to the right one?**

Use a `grade_syntax(output, test_case)` function that reads the test case's `format` field. This is the selection step in code-based grading, where Python code scores the syntax of Claude's generated output:

```python
def grade_syntax(output, test_case):
    if test_case["format"] == "json":
        return validate_json(output)
    if test_case["format"] == "python":
        return validate_python(output)
    return validate_regex(output)
```

A format of `"json"` calls `validate_json`, and `"python"` calls `validate_python`. Any other value falls through to `validate_regex`, since there is no explicit check for a regex label. Each validator tries to parse the output and returns 10 on success or 0 on a parse error, and `grade_syntax` returns that score.